Claude's iOS app integration connects the Claude app to an iOS device's system apps: Messages, Mail, Calendar, Maps, Reminders and Location Services. Compatible third-party apps work as well. From inside a conversation, Claude can draft messages, emails or calendar events, find locations and manage reminders. The integration is supported on all Claude plans, with two exceptions. Health features, which are in beta and available only in the US, require a Pro, Max or Ultra plan. Members of Team and Enterprise plans can't currently use the location tool.